During a launch-day review, a dozen teammates pile feedback onto the checklist page that Hana, an engineering lead, published from Claude Code. Partway through the hour, her session stops picking up their new messages to Claude. The checklist is an artifact, a live web page on claude.ai that Claude Code (v2.1.228 or later) watches for comments, and the team has hit a limit.

After 60 comments or thread activations from other editors on an artifact within an hour, Claude skips their new comments on that artifact until that hour's comments age out. A thread activation happens when someone sends a comment with **Send to Claude** selected or mentions `@claude`. The count covers other editors, the people given the **Editor** role on Team and Enterprise plans, and it applies to that artifact.